**Case Notes: Four Platforms That Automate Research and Screening**

The following notes summarize four platforms profiled by Anthropic in "Building AI agents for startups" on November 3, 2025. Each pairs the work that was automated with the scale and results that the article reported.

**BlueFlame: financial documents.** Lean investment teams used it to analyze documents full of charts and graphs, which it processed with Claude's vision capabilities. It handled an average of 30 client queries a day and compared hundreds of companies at once. Document analysis went from 4+ hours to minutes.

**Biomni: biomedical research.** This Stanford-developed platform covers literature reviews, bioinformatics analysis and experimental protocol design. Three weeks of research analysis became 35 minutes, which the article calls 800x faster, with human-level performance on biomedical benchmarks. Cloning experiments were validated as equivalent to the work of an expert with 5+ years of experience.

**Genspark: multi-agent search and tasks.** A multi-agent system divides work among several AI components. In Genspark's, Claude was the master coordinator of eight specialized AI models. The company served over five million users and reached $36M in annual recurring revenue (ARR) within 45 days of launching its Super Agent platform. Five minutes of automated research in its AI slides feature matched three hours of manual effort.

**Micro1: candidate interviews.** The talent sourcing platform used Claude to run 3,000+ AI-powered interviews every day. Recruitment costs were 85% lower than with traditional methods, and candidates screened by AI passed human interviews at 5x higher rates.